**Requiring passing tests and zero type errors in Claude Code**

Say a billing module needs its tests passing and its type errors gone before Claude Code stops working. Both outcomes show up in output Claude produces, which matters because the evaluator that confirms completion sees only the transcript. That makes them a suitable completion condition for the `/goal` command:

```
/goal all tests in src/billing pass, and the type checker reports zero errors
```

If you change your mind and want the condition removed, run `/goal clear` to cancel it.